Leila is a sales development rep who has just been handed a list of unfamiliar companies. For each one she opens a dozen browser tabs, copies snippets into a spreadsheet and ends up with trivia rather than anything she can use in a pitch. The Sales plugin for Claude Cowork includes a skill for this job: `/account-research`. It researches a company or a person and returns actionable sales intel. Leila adds the Sales plugin, then runs `/account-research` on the company she is targeting or on the individual she plans to contact. The same plugin ships `/call-prep`, a separate skill that prepares for a sales call with account context, attendee research and a suggested agenda. If her admin manages plugins, Sales may not be available to her yet.